**Q: Can my slash command let people know when they're running an outdated copy of my plugin?**

It can, using the update-notification pattern from the marketplace-considerations reference in the plugin-dev plugin's command-development skill. The Claude Code command compares its current version with the latest one, if that is available. On a mismatch it shows both versions, what's new, the update command and a release notes link. The notice doesn't stop anything, and the command continues afterward.

```markdown
if [ "$CURRENT_VERSION" != "$LATEST_VERSION" ]; then
  📢 UPDATE AVAILABLE

  New version: $LATEST_VERSION
  Current: $CURRENT_VERSION

  What's new:
  - Feature improvements
  - Bug fixes
  - Performance enhancements

  Update with:
    /plugin update plugin-name

  Release notes: https://releases.example.com/v$LATEST_VERSION
fi

[Command continues...]
```

Here `plugin-name` and the release notes URL are example values.